Screenwriters using a plot-outlining tool asked for a larger choice of models, and its developer wants to offer the Opus family from the company's AWS account. Four Claude Opus models are served by Claude in Amazon Bedrock on the `bedrock-mantle` endpoint:

- Claude Opus 5.5: `anthropic.claude-opus-5-5`
- Claude Opus 5: `anthropic.claude-opus-5`
- Claude Opus 4.8: `anthropic.claude-opus-4-8`
- Claude Opus 4.7: `anthropic.claude-opus-4-7`

They differ in access, because Amazon Bedrock sets criteria for each model individually. Opus 4.8 and Opus 4.7 are open to all Amazon Bedrock customers. For Opus 5.5 and Opus 5, the developer has to look up the criteria under Amazon Bedrock model access in the AWS console before adding them to the tool's menu.